**`cache_creation_5m_tokens`, `cache_creation_1h_tokens` and GenAI span attributes**

`cache_creation_5m_tokens` and `cache_creation_1h_tokens` are two fields that Claude Code 2.1.300 (October 14, 2026) added to its OpenTelemetry `api_request` event. Together they split cache writes by lifetime. That version also put OpenTelemetry GenAI semantic-convention attributes on Claude Code's trace spans. Examples of those span attributes include:

```text
gen_ai.provider.name
gen_ai.conversation.id
gen_ai.tool.name
error.type
```

The cache fields belong to the event, and the GenAI attributes belong to trace spans.